The `code_execution` result block, under the Claude API's programmatic tool calling, appears only after the running code completes. Since that code calls your client tools and pauses for their output, completion can take more than one round of tool results. In each round, send nothing after the `tool_result` blocks: trailing text or other content makes the request fail with a 400 `invalid_request_error` whose message includes `only tool_result blocks are allowed`.